**We ran the EFS Terraform on a throwaway build machine. Is saving the `.tf` file enough before we tear it down?**

It isn't. The Terraform file for Enterprise Frontier Safeguards (EFS, in beta) customer-owned storage on Amazon S3 has no backend block, so Terraform keeps its state in the folder where you applied it. Preserve that entire folder, including these:

```text
terraform.tfstate
.terraform/
.terraform.lock.hcl
```

Without the state, your next apply fails at the bucket. It keeps failing until you either restore the state or run `terraform import` for the resources. Copy the whole folder off the machine before you remove it.